**Why does the AWS part of the Anthropic Java SDK show a version like 0.3.0? Is that the SDK's version?**

That number belongs to one module. The anthropic-java-aws module lives inside the Anthropic Java SDK repository, anthropics/anthropic-sdk-java, but it keeps a changelog of its own, and that changelog has its own version numbers. Version 0.2.0 of anthropic-java-aws was dated 2026-04-09, and version 0.3.0 was dated 2026-05-11. When you see 0.2.0 or 0.3.0 attached to anthropic-java-aws, read it as that module's release number. To find out what changed in the AWS module between those releases, check the anthropic-java-aws changelog in the same repository.